Claude Platform now lets you choose where inference runs at two levels. An individual API call to a Claude 4.6 or later model can specify `"us"` or `"global"` through `inference_geo`. A workspace can apply a policy to all of its keys through the Console settings `allowed_inference_geos` and `default_inference_geo`. Together they take over from a single organization-wide setting that sent all requests to US infrastructure, the legacy global routing opt-out.